**`UserPromptSubmit` blocking and local files in Claude Code**

A `UserPromptSubmit` hook in Claude Code runs before Claude processes a submitted prompt and can block it. Blocking is not a way to keep a secret off disk. The blocked prompt can still be present in local files such as the session transcript and the prompt history. This holds whether or not the hook sets `suppressOriginalPrompt`, the field that removes the prompt text from the block message shown to the user.